**A shell check before launch day**

A museum's audio-guide generator isn't written yet, but its EKS pod and Anthropic-side settings are in place. The platform engineer wants proof that authentication works before handing over.

Workload Identity Federation (WIF), which trades a pod's projected token for a Claude API access token, can be tested with cURL from inside the pod. POST JSON to `https://api.anthropic.com/v1/oauth/token`, using the JWT-bearer grant type and the token file's contents as `assertion`:

```bash
JWT=$(cat "$ANTHROPIC_IDENTITY_TOKEN_FILE")

curl -sS https://api.anthropic.com/v1/oauth/token \
  -H "content-type: application/json" \
  -d @- <<JSON
{
  "grant_type": "urn:ietf:params:oauth:grant-type:jwt-bearer",
  "assertion": "$JWT",
  "federation_rule_id": "$ANTHROPIC_FEDERATION_RULE_ID",
  "organization_id": "$ANTHROPIC_ORGANIZATION_ID",
  "service_account_id": "$ANTHROPIC_SERVICE_ACCOUNT_ID",
  "workspace_id": "$ANTHROPIC_WORKSPACE_ID"
}
JSON
```

The four IDs come from environment variables set in the Pod spec. Success yields an `access_token` beginning with `sk-ant-oat01-`, and a failure can be a `401` `authentication_error`.